`OTEL_LOG_TOOL_DETAILS=1` gives Claude Code's OpenTelemetry events the call detail needed to audit Model Context Protocol (MCP) server activity. It works together with the logs exporter, which must also be enabled:

```bash
export CLAUDE_CODE_ENABLE_TELEMETRY=1
export OTEL_LOGS_EXPORTER=otlp
export OTEL_LOG_TOOL_DETAILS=1
```

With both in place, MCP operations produce structured events holding details such as the server name, the tool name, and the call arguments. These details appear alongside the standard identity attributes that each event carries.